Mei, a support engineer, wants Claude to answer questions from text files kept in a folder. Her first attempt is a hand-written Python loop that opens each file, and she is unsure what shape LlamaIndex wants the results in.

LlamaIndex's `SimpleDirectoryReader` covers this step. The Claude Cookbook notebook "RAG pipeline with LlamaIndex" (March 1, 2024), which builds basic document retrieval and question answering with Claude Opus 5.5, gives the reader a folder path and calls `load_data()`:

```python
from llama_index.core import (
    SimpleDirectoryReader,
    VectorStoreIndex,
)

documents = SimpleDirectoryReader("./data/paul_graham").load_data()
```

The class is imported from `llama_index.core`. In the notebook, `./data/paul_graham` holds a sample Paul Graham essay downloaded in the previous step. The resulting `documents` go straight into `VectorStoreIndex.from_documents(documents)` for indexing. Mei deletes her loop and swaps in the path of her own folder.